**Confirming that a custom classifier model took effect**

After choosing a classifier model for Claude Code auto mode with `CLAUDE_CODE_AUTO_MODE_MODEL`, available from v2.1.302, you can verify it by triggering one review and reading the record. Launch with `claude --permission-mode auto --debug-file classifier-debug.log`, then ask Claude to run `curl https://example.com`. Seeing your model after `model=` in the log confirms the setting. The line that carries that value contains `classifier_request_started`.